**Clones succeed but the agent can't write anything back. Which setting controls that?**

Our settings file for self-hosted Claude Managed Agents lists `github.com` under `git.allowed_hostnames` and nothing else for Git.

**Answer:** You've configured read-only access. Writing depends on `git.allowed_push_refs`, and leaving it out means agents can't push. Add the branches they may push to, then apply the change:

```yaml
git:
  allowed_hostnames:
    - github.com
  allowed_push_refs:
    - refs/heads/agent/
```

Opening a branch to pushes also opens it to force pushes, which can erase that branch's history. Your server won't block one; only the Git host can. Set up protection on the host for any important branch before you let agents push to it.